**To make redeploys snappier I was going to set `stop_grace_period: 10s` on every container in our Claude Enterprise MCP tunnel Compose file. Any reason not to?**

Yes. In the reference file, each grace period is longer than that service's own shutdown setting, and 10s would be shorter than both.

```yaml
  mcp-proxy:
    stop_grace_period: 35s
  tunnel-client:
    stop_grace_period: 70s
```

The 35s for `mcp-proxy` exceeds `shutdown_timeout` in the proxy config, which the reference `config/mcp-proxy.yaml` sets to `30s`. The 70s for `tunnel-client` exceeds `drain_timeout` in the client config, which the reference `config/tunnel-client.yaml` sets to `60s`. If you edit either pair, keep the Compose `stop_grace_period` longer than the matching timeout.